Finding out which search terms waste budget in a Google Ads account, and adding negative keywords, are two of the jobs claimed for one Claude marketplace plugin. The same listing says the plugin can check conversion tracking, research keywords, change bids and budgets, create ads and campaigns, and audit the account. All of these claims belong to the listing for "OG for Google Ads: Manage, Audit & Report".